Marcus designs interfaces and is adjusting the web app in the Anthropic Computer Use Demo, part of the anthropics/claude-quickstarts repository. He expects to make many small edits and asks a teammate whether he has to set something up so that the app picks up changed files.

That setup is already done. The demo uses a Streamlit app for interacting with its agent loop, and Streamlit is already configured with auto reloading, meaning that it reloads when the code changes.

The development setup pairs this with a mount. Its `docker run` command mounts the repo inside the Docker container with this option, so that files can be edited from the host machine:

```bash
-v $(pwd)/computer_use_demo:/home/computeruse/computer_use_demo/
```

Marcus edits on his own computer and views the Streamlit interface alone at http://localhost:8501, or the combined chat and desktop view at http://localhost:8080.